Two events can set the time that Claude shows beside a logged-in device or browser: the session being used, or the session being modified by a policy change. That time appears in the sessions list under Settings > Account. The updated Settings layout labels it "Last active," and otherwise the field is called "Updated."